**Q: Can any Claude organization use file transfers with connectors once an owner wants them, or do some setups rule it out?**

Some setups rule out this beta feature, which lets Claude send files to connected apps and save files from them. Organizations that can't use it include:

- Those using HIPAA settings, zero data retention, customer-managed encryption keys, Access Transparency, or an IP allowlist
- Those whose default workspace keeps data outside the US
- Those set up for FERPA, and Claude for Teachers accounts

One further restriction covers sending specifically: sending files isn't available to organizations that allow inference hooks.